Claude was chosen by one customer quoted on Anthropic's Claude Platform page through a decision the customer called "entirely data-driven." It tested multiple model providers side by side. In those comparisons, the customer said, Claude consistently delivered the best results on two measures: case resolution rates and customer satisfaction scores. The quote does not name the model version or the other providers.